**The P/R/O/M framework**

P/R/O/M is the framework that organizes the evaluation rubrics in Anthropic's k12-teacher-skills GitHub repository, rubrics developed jointly by Anthropic and Learning Commons to benchmark AI-generated K-12 classroom materials. Every criterion falls into one of four buckets, and the name comes from their initials: P for Pedagogy, R for Rigor, O for Output/Formatting and M for Model Scaffolding. In the rubric CSV files, the `Bucket` field records which of the four a criterion belongs to.